**Create Action URL on Google Cloud (Anthropic managed)**

Create Action URL, from the beta user profiles API, has its own address on Google Cloud (Anthropic managed), under the host `claude.googleapis.com`. The `anthropic-version: 2026-10-21` header and the `enroll_end_user` body are identical to those in the direct Claude API call.

```bash
curl https://claude.googleapis.com/v1/projects/$ANTHROPIC_GOOGLE_CLOUD_PROJECT/locations/global/claudeOrganization/invoke/v1/user_profiles/$USER_PROFILE_ID/action_urls \
    -H 'Content-Type: application/json' \
    -H 'anthropic-version: 2026-10-21' \
    -H "Authorization: Bearer $(gcloud auth application-default print-access-token)" \
    -d '{
          "action": {
            "type": "enroll_end_user"
          }
        }'
```